An engineering firm has Windows workstations, Macs and Linux machines that all read one configuration from a bootstrap server. Keanu wants each to show budget text above the message box, but the Windows script lives at a different path.

The status line key in Claude Desktop on third-party (3P), `sessionStatusLine`, accepts `platformOverrides` with a `command` under `win32` (Windows), `darwin` (macOS), or `linux`. The top-level `command` is required and runs on any system not listed:

```json
{
  "sessionStatusLine": {
    "command": "/opt/example/bin/status-line",
    "platformOverrides": {
      "win32": { "command": "C:\\Program Files\\Example\\status-line.ps1" }
    }
  }
}
```

Versions before 4.16336.0 reject the whole key when it contains `platformOverrides` and show no status line, so Keanu waits until every device has updated. In a macOS profile, a Windows registry policy, or the Linux configuration file, he would set only `command`.